Each result row of `GET /v1/organizations/analytics/usage_report`, the legacy Claude API usage report for Claude Enterprise organizations, carries six metrics. `uncached_input_tokens` counts uncached input tokens processed, `cache_creation` covers input tokens for cache creation, `cache_read_input_tokens` counts input tokens read from the cache, and `output_tokens` counts tokens generated. `requests` gives the request count, and `server_tool_use.web_search_requests` gives the number of web search requests made. The call needs an API key with the `read:analytics` scope. The metric part of a row looks like this:

```json
{
  "cache_creation": {
    "ephemeral_1h_input_tokens": 0,
    "ephemeral_5m_input_tokens": 0
  },
  "cache_read_input_tokens": 0,
  "output_tokens": 0,
  "requests": 0,
  "server_tool_use": {
    "web_search_requests": 10
  },
  "uncached_input_tokens": 0
}
```